Last spring a landscaping contractor had trouble with the quote generator, and an account manager remembers Anthropic limiting that account. The developer of the quoting app pulls the contractor's record today and finds an empty list.

That result is expected on Claude Platform. A user profile is the record for one end customer, and its `enforcement_actions` field lists only the restrictions and bans that are currently open. Once an action ends, it drops off the list, so this field can't show what happened in spring.

An app that needs a history has to store the actions as it reads them. The developer can list user profiles at regular intervals, since Anthropic sends no webhook events for these changes, and save each action's `id` (starting with `enac_`), `type`, `reason`, `opened_at`, and `expires_at` in the app's own database.